**We require compliant devices, yet someone connected Claude to Microsoft 365 from a non-compliant laptop with no error. Is the policy being ignored?**

Device compliance policies are supported for Claude's Microsoft 365 connector, but the check shows up later. In Anthropic's testing, the Conditional Access policy is evaluated against the device the member connects from. A non-compliant device isn't stopped at the connect screen; its requests fail from the first tool call afterwards.

The connection then carries that device record. Ongoing access is checked against the record rather than the device currently in use, until the member reconnects, and each member's most recent connection is the one that counts. Keep the policy assigned to the Claude applications, because excluding them removes the check.